**Retrying an unfinished connector sign-in on Free, Pro, Max, or Ultra**

Suppose someone on a Free, Pro, Max, or Ultra plan adds an MCP connector on claude.ai or in Claude Desktop, is asked whether to continue with their Claude account, and leaves before the first sign-in is complete. When they try again, Claude asks the question a second time. Both prompts, at adding and at the retry, are the **How do you want to sign in?** dialog box, shown for connectors that offer Claude as a sign-in option, which is in beta. Claude's mobile apps are excluded.